Three conditions on the bucket side must hold when the Claude Admin API attaches your Amazon S3 bucket to an Enterprise Frontier Safeguards (beta) workspace. The bucket is activated, `external_storage_id` identifies an External Storage record in your organization, and the bucket's user profile equals the workspace's (or neither has one). Missing either of the first two yields `storage_not_attachable`: fix it and send again, or ask your Anthropic account team when the `message` cites a different reason. Breaking the third yields `storage_profile_mismatch`, where you follow the `message`.